"Tool runner" is the name of an Anthropic Java SDK feature that takes over two jobs in tool use with Claude: running the tools and sending their results back. In a hand-written loop, the application does both itself, dispatching each tool call and returning a result for it. The tool runner is the option to pick when the application has no need for custom control over tool execution.